The no-interactive-prompts rule for Agent Skill scripts is a hard requirement of the agent execution environment. Agents work in non-interactive shells, which means they cannot respond to TTY (terminal) prompts, password dialogs or confirmation menus. A bundled script that blocks while waiting for interactive input will hang indefinitely, as this one does:

```
# Bad: hangs waiting for input
$ python scripts/deploy.py
Target environment: _
```